Logging failed runs separately from successful ones requires a signal of how each execution ended. With the Claude API's code execution tool, where Claude runs code in a sandboxed container, that signal is the `return_code` field, which indicates success or failure. Look for it in the response block that carries the execution output, whose type is `bash_code_execution_tool_result`.